What does a given custom role allow on each connector, and which blocks are in place? A Claude Enterprise administrator can answer through the Connectors API (beta) with an Enterprise Admin API key holding `read:connectors`, which also lists the organization's connectors and members' requests. Acting on the findings, whether by setting or lifting a block or by approving or denying a request, takes a second scope called `write:connector_requests`.